**Q: Mailchimp is the email tool bundled with Anthropic's marketing plugin, isn't it? That's what we send our newsletters with.**

No, the included one is Klaviyo. In the marketing plugin from the GitHub repository anthropics/knowledge-work-plugins, the Email marketing category includes a Klaviyo MCP server. Mailchimp is listed as one of the other options, alongside Brevo and Customer.io. You can still use Mailchimp by connecting an MCP server for it: plugin files refer to the category with the placeholder `~~email marketing`, which stands for whatever tool the user connects, and the plugin's `CONNECTORS.md` says any MCP server in the category works.